**The Verify stage of a forward proxy setup, in order**

Verify is the closing stage of setting up an HTTP forward proxy for a Claude Enterprise MCP tunnel, and it has a fixed order on both Helm and Docker Compose. It begins with the tunnel client's log, where `relay authenticated` lines should list your route names and `at capacity` should be absent. If the output differs, troubleshoot the connection first. The stage ends with testing the tunnel by making a tool call.